Managing agents, skills, environments, vaults and observability tools, along with building and testing with Claude, happens in a development environment run by Anthropic. AWS customers gained access to it through the Claude Platform on AWS, whose general availability Anthropic announced on May 11, 2026. That environment is called the Claude Console.